**Glossary of Linked billing terms for support staff**

The entries below cover vocabulary that comes up when an application uses Linked billing in Claude Platform OAuth.

**Beta Service.** This is the status of Claude Platform OAuth. It means prerelease software, provided under your agreement with Anthropic, such as the Commercial Terms of Service, and the Service Specific Terms. Endpoints, parameters, and behavior can change during the beta, and the service might not be suitable for production use. Every other entry here carries that caveat.

**Linked billing button.** An application can add a Claude button for one of two purposes: sign-in or Linked billing. The two buttons have the same design, with the Claude logo placed before the words.

**Approval page.** Customers of a Linked billing app see this page. A developer who has studied it is able to help a customer who has a question about it.

**Emails.** Linked billing also reaches customers by email. These messages belong to the customer-facing side of the feature, so the people who answer support requests should know them as well as they know the approval page.

**Spend caps.** Caps on spending are visible to the app's customers. When a customer mentions one, the developer's familiarity with spend caps is what makes a useful reply possible.

**Test users.** These are the users that a developer adds to a Linked billing app in order to test it. Unlike the approval page, the emails, and the spend caps, which customers encounter, adding test users is a task on the developer's side.